A QA lead at a bicycle retailer is testing an assistant that advises people who don't yet know which bike to buy. She wants it to avoid a long interview, to base its advice on the shop's buying guides, and to leave the cart alone while it is advising.

Her concerns match the `purchase-research` shopping flow. For it, the `/add-commerce-flow` command in the commerce-builder Claude Code plugin, from anthropics/commerce-agents, says the starter eval cases should pin four things. There is at most one intake turn. The criteria follow a read of `search_policies`, the tool that supplies buying guides in this flow, checked with `calls_tool`. A research turn writes nothing, checked with `never_calls` on the cart tools. The sources listed in a guide name retrieved material only. Running `/add-commerce-flow purchase-research` copies the skill, wires the tools and writes these cases.